Lacking a quality test does not block latency work on a Claude API application, but it limits what may be claimed. Profiling the wait, listing options and drafting diffs all proceed. Calling a change a win does not, treating any change as safe without a check does not, and a gain in seconds is never quoted unless a measurement produced it. The way to remove the gap is to build an eval, which this command does:

```
/claude-api build-eval
```